**Typed `/ship` in a Claude Code cloud session and got a code review. Bug?**

That is one of the signs that `/ship`, the Claude Code command for opening a pull request and following up on it, isn't available in your session. The problem shows up in three ways: the command is absent from the `/` menu, typing it launches `/code-review`, or Claude Code answers `Unknown command: /ship`. Since you're in a cloud session, the fix is to switch locations. Go to your local clone of the repository, start the Claude Code CLI there, and run `/ship` from that session.